Before handing a new chat bot to the warehouse supervisors, Dmitri, a tester at a logistics firm, asks what he should try so that he can call it working. The bot was built from the sample in the Zoom plugin's chatbot setup example, found in Anthropic's knowledge-work-plugins repository, and that example comes with a four-item testing checklist.

Three items are typed in Zoom Team Chat with the sample's slash command, `/mybot`. Typing `/mybot help` should show the help message. Typing `/mybot ping` should return "Pong! 🏓". Typing `/mybot demo` should show buttons, which in the sample are labeled Option A, Option B and Cancel.

The fourth item is to click a button and see a confirmation message. Clicks arrive as the `interactive_message_actions` event, while typed commands arrive as `bot_notification`, so the last check exercises a different handler from the first three.